# Decision guide: cost, cache, context and limits in Claude Code

Four items from Claude Code 2.1.247 (August 26, 2026) and 2.1.248 (August 27, 2026) concern spending or capacity. Each answers a different need.

**Your existing project spends too much on the Claude API.** Use `/claude-api cost-optimize`, added in 2.1.247. It profiled a project's Claude API spend and then worked through cost levers one measured change at a time. The levers were caching, token hygiene, batch, effort and model choice. The same release extended the `/claude-api` skill to the Admin API: organization members, invites, workspaces, API keys, rate limit reports, workload identity federation and CMEK.

**One agent needs its own prompt cache lifetime.** Set `experimental.cacheTtl` in that agent's frontmatter. Version 2.1.248 introduced this per-agent time to live (TTL) with two values, `"5m"` and `"1h"`. It applied only when no subagent TTL setting was configured, so check for such a setting first.

**You need a higher usage limit.** Run `/usage-credits` to request one from your admin. Version 2.1.248 added the command for Enterprise organizations billed through AWS Marketplace, for self-serve Enterprise, and for Enterprise trials.

**You want to know when a long Sonnet 5 session will auto-compact.** Version 2.1.247 changed the default auto-compact window for Sonnet 5 to its full 1M context. For sessions on the 1M window, the threshold moved from about 934K tokens to about 967K. Those figures were reported for Sonnet 5 on the 1M window and should not be assumed for other models.